Students on a chess-coaching site talk through a game with Claude over many turns. The site's developer tried dropping the thread's identifier next to `model` and `messages`, hoping to tie each traced call to its lesson. With the Anthropic TypeScript SDK's OpenTelemetry support, a conversation ID belongs elsewhere: in the request options, the second argument of `client.messages.create`.

```typescript
const message = await client.messages.create(
  {
    model: "claude-opus-5-6",
    max_tokens: 1024,
    messages: [{ role: "user", content: "Why was my knight move weak?" }],
  },
  { openTelemetry: { conversationId: "conv_42" } },
);
```

The first object carries `model`, `max_tokens` and `messages`. The second holds `openTelemetry` with `conversationId` inside it. These options apply to that one call, so the coaching site passes the lesson's ID on each request that should be tagged with it.